**I need one very long response per request, such as a huge generated code file. How high can the output cap go in batch jobs?**

On the Message Batches API, the `max_tokens` cap was raised to 300k for Claude Opus 4.6 and Claude Sonnet 4.6 on March 30, 2026. You enable the higher cap by including the beta header `output-300k-2026-03-24`.

The increase is meant for longer single-turn outputs: long-form content, structured data, and large code generation tasks such as yours. Three conditions define this release. The request goes through the Message Batches API, the model is Claude Opus 4.6 or Claude Sonnet 4.6, and the `output-300k-2026-03-24` header is present.